A commercial greenhouse runs a C# assistant that plans watering and planting, and its developer has already moved the request to `client.Beta.Messages.Create` in the Anthropic C# SDK. Now he wants to give Claude a tool and is unsure what kind of collection the request expects.

On the beta path, tool definitions belong in the `Tools` property as a `BetaToolUnion[]` array. `BetaToolUnion` and the `BetaTool*` classes go with the `Anthropic.Models.Beta.Messages` namespace. The line is needed for tool features:

```csharp
var response = await client.Beta.Messages.Create(new MessageCreateParams
{
    Model = "claude-opus-5-6",
    MaxTokens = 4096,
    Betas = ["<beta-flag>"],
    Messages = [ new BetaUserMessageParam { Content = "Plan next week's seedling schedule." } ],
    Tools = new BetaToolUnion[] { new BetaSomeTool { ... } },
});
```

`BetaSomeTool`, the `...` and `<beta-flag>` are placeholders. He swaps in the real beta tool class, its settings and the feature's flag; the advisor tool's class, for instance, is `BetaAdvisorTool20260301`.